**Do I still need the beta header to work with plugins in the Ruby SDK? And where did the `set` method go?**

The header is no longer needed. Anthropic Ruby SDK 2.21.0, released on 2026-12-14, added support for plugins and plugin marketplaces outside beta. The beta plugins methods and commands stopped sending the `ce-plugins-2026-09-01` beta header, because the API no longer needs it.

As for `set`, it was renamed. In the SDK libraries and the CLI, the beta method and command that write a plugin's installation setting changed from `set` to `update`, which is the name they have outside beta. Replace calls to `set` with `update` when you upgrade.